Priya runs platform engineering at a logistics company, and she is tired of adding people to access groups by hand. She wants each person's place in a group written down in the same reviewed configuration files that hold the rest of her Anthropic organization setup.

The Anthropic Terraform provider covers this case. It manages an Anthropic organization and Claude Managed Agents resources as code, and it includes a resource named `anthropic_beta_rbac_group_member`, which represents one User's membership in an RBAC Group. Priya declares one such resource for each person and group pair.

To get the provider, her configuration uses `source = "anthropics/anthropic"`, the only official source address, and `terraform init` installs it from the Terraform Registry. The provider is in public beta, so later releases may bring breaking changes that require her to update her configuration.